**A full `results.jsonl` row, by example**

`results.jsonl` rows in the `/claude-api hillclimb` workflow, which improves a Claude-powered app against a fixed eval, are JSON objects like this one:

```json
{ "prompt_id": "case_17", "rep": 0, "prompt": "...full prompt text...",
  "tags": ["topic-a", "hard"],
  "grade": {"pass": 1, "quality": 7.2, "verbosity": 3.0},
  "explanation": {"quality": "Cites two sources; balanced."},
  "model": "claude-opus-5-6",
  "latency_s": 12.4,
  "tool_calls": 2, "web_searches": 1,
  "usage": {"input_tokens": 1200, "output_tokens": 480} }
```

This row covers repetition 0 of `case_17`. It stores the prompt, two tags, three scores, the judge's reasoning for `quality`, and the responding model `claude-opus-5-6`. It also records a latency of 12.4 seconds, two tool calls, one web search and the token counts.